**Q: Command won't run because some built-in plugin is off. How do I tell which one?**

Read the message that Claude Code shows. Starting with Claude Code 2.1.333, the message for a command whose built-in plugin is off or not running names that plugin the way `/plugin` lists it. You can open `/plugin` and look for the same name there. `/radio` and `/stickers` are examples of commands that, as of that release, need their built-in plugins running.

A related change in 2.1.333 concerns attribution of command output: command answers were changed to name only the plugin that wrote them.